**Can someone decode `echo: http://hello-mcp:9000` piece by piece? I can't tell which part Claude sees.**

That line is the one route in the proxy config of the MCP tunnels quickstart for Claude Platform (research preview):

```yaml
routes:
  echo: http://hello-mcp:9000
```

The key on the left, `echo`, is the part Claude uses. It is the subdomain in `https://echo.<your-tunnel-domain>/mcp`. The URL on the right is the route's target. Its host, `hello-mcp`, is the Docker Compose service name of the sample MCP server. Its port is the one that `hello_server.py` listens on, set in this Python call:

```python
mcp.run(transport="streamable-http", host="0.0.0.0", port=9000, stateless_http=True)
```